An access token is the credential to use for the sensitive Claude Admin API actions that a Console Admin API key can't perform even with **Allow API keys to perform sensitive actions** on. Those actions are setting a workspace's External Storage or human review, adding, changing, or deleting OpenTelemetry destinations or changing their workspaces, and sending `data_controls` requests. If the tool takes only an API key, use a personal key or service account key that's scoped to the organization.